A student in a security course assumes that one scanner alert tells the whole story. His instructor asks him how many machines are really at risk from that alert, and he cannot say without opening several other systems.

The Cogent case study on claude.com lays out the path that an investigating agent has to follow. A vulnerability first surfaces in a scanner. That finding points to a specific software version. The version maps to a set of assets, and those assets differ in how exposed they are, depending on the compensating controls, meaning other protections, that are in place. The evidence sits in disparate systems, and the agent must carry it from link to link without losing the thread. Cogent, which builds such agents, chose Claude Opus and Haiku models after testing this kind of multi-step work.